**How to redo a cost forecast after adding Claude API features**

A forecast for a Claude API application goes stale when a new feature changes what is billed, cleared or cached. Work through these steps for whichever features you added.

1. **Message Threads.** This feature, used through the `thread` field, affects price and also rate limits, so revise the spending line and the capacity line together. Record whether `cache_control` is set on the thread. If you use the SDK helper for your language, note that in the forecast so that a reviewer knows which code path was measured.

2. **Context Editing.** This feature clears content from the context, and its configuration decides what goes. Write down the thresholds and the minimum-to-clear setting that you chose. Context Editing has an effect on the prompt cache, so cache figures gathered before you enabled it should be measured again, as should figures gathered under a different configuration.

3. **Tool Search.** Although it is a tool feature, it belongs in the caching review as well, because it interacts with the cache. Read how that interaction works, then rerun representative traffic with Tool Search in place.

4. **Structured Outputs.** You request schema enforcement through `output_config.format`. Behind it is a grammar that gets compiled and cached. List this on a separate line from the prompt cache, so that a reader who sees the word "cached" knows that it refers to the grammar.

5. **Label each measurement.** Next to every number, state which of the four features were active and with what settings.

Take the actual prices, thresholds and limits from the current Claude Platform documentation for each feature on the day that you forecast.